**Typing an `execute` override in a TypeScript desktop driver**

Overriding `execute` in a desktop driver written with the Claude TypeScript SDK calls for types on its `name` and `input` parameters. They are not imported from the same path as the beta class `BetaAbstractComputerToolset20260801`, which comes from `@anthropic-ai/sdk/helpers/beta/toolsets`. Import them from `@anthropic-ai/sdk/resources/beta`, then give `input` the type `BetaComputerMemberInput` and `name` the type `BetaComputerMemberName`.

```typescript
import { BetaAbstractComputerToolset20260801 } from "@anthropic-ai/sdk/helpers/beta/toolsets";
import type {
  BetaComputerMemberName,
  BetaComputerMemberInput
} from "@anthropic-ai/sdk/resources/beta";
```